Eleven drug-resistant bacterial strains, among them MRSA, Acinetobacter baumannii and Pseudomonas aeruginosa, are the targets of an antibiotic design capability that Claude can access through the EDEN by Basecamp Research connector. Its output is a set of novel antimicrobial peptide candidates with predicted potency against those strains, intended for research use only. Basecamp Research names this capability EDEN-AMP, with AMP being the abbreviation for antimicrobial peptide.